A Claude Managed Agents session that refuses its next turn, or an agent whose new sessions are rejected, may have lost permission for its pinned geography. Both outcomes follow when a workspace admin removes that geography from the workspace's allowed list after the agent was created. No exception is made for agents or sessions that predate the change. This is how the beta feature strictly enforces an agent's `inference_geo` pin against the workspace's `allowed_inference_geos`.